**Does ZDR cover Claude in Chrome?**

No. Zero data retention, usually shortened to ZDR, is not supported for Claude in Chrome, the browser extension that allows Claude to read, click, and navigate websites on behalf of users. Claude Cowork is in the same position: ZDR isn't supported there either. Owners of Team and Enterprise organizations can take this into account when deciding whether to offer the extension. The **Enable for your team** toggle in **Organization settings > Claude in Chrome** enables or disables Claude in Chrome for the entire organization.